Git for Windows (Git Bash) stopped being a requirement for Claude Code on Windows in version 2.1.120, dated April 28, 2026. When it was absent, Claude Code used PowerShell as its shell tool. A related change had shipped five days earlier in 2.1.119 (April 23, 2026), which allowed PowerShell tool commands to be auto-approved in permission mode, the same way Bash commands were handled.